During testing, a QA analyst at an e-learning company sees two neighboring error numbers, 4 and 5, while setting up small-group rooms. He is unsure whether to file them as one problem.

They describe different states. In the Zoom Windows Meeting SDK, "BO" stands for breakout room, and both codes concern the upload of the BO list. Code 4, `BOControllerError_BO_LIST_IS_UPLOADING`, means the BO list is being uploaded, so the upload is still in progress. Code 5, `BOControllerError_UPLOAD_FAIL`, means the BO list upload failed. The analyst should therefore record which number appeared: 4 for an upload that was under way at that moment, and 5 for one that did not succeed. Writing the full constant name next to the number in the report keeps the two apart.